The privacy-legal cold-start-interview skill, in the anthropics/claude-for-legal repository, tells Claude to sanity-check legal facts that the user states during setup, where a check is possible, before writing them into the configuration. It lists rule citations, statute numbers, case names, deadlines, thresholds, jurisdictions and registration numbers. If a statement conflicts with Claude's understanding or with something the user pasted, Claude is to raise it with the tag `[premise flagged — verify]` and ask which version goes in the profile. The skill's reason is that a wrong fact in CLAUDE.md, the plugin's configuration file, propagates into every future output.